**Q: How do I make a tool completely unavailable to my Claude Agent SDK agent? Omitting it from the allowed list didn't get rid of it.**

Add it to `disallowed_tools`. In the Python Claude Agent SDK, that removes the tool entirely from Claude's context. Omission works differently: `allowed_tools` names the tools Claude can use without asking for approval, so a tool left out of that list stays available and just needs approval first. Read-only tools such as `Read` don't even need that, since they're always allowed by default. Think of `allowed_tools` as pre-approval and `disallowed_tools` as removal.